**Airwallex `list_billing_invoices`**

`list_billing_invoices` is the Airwallex tool for listing invoices. According to the connector notes in Anthropic's small-business plugin, asking what is unpaid takes two filters together, because a `VOIDED` invoice still reports `UNPAID`:

```
status: FINALIZED
payment_status: UNPAID
```

Each row carries `billing_customer_id` and no customer name; `retrieve_billing_customer` supplies the name and email. The `number` field is Airwallex's own numbering, and the ledger invoice number, when present, sits in `metadata`. The date filters `from_created_at` and `to_created_at` take the `+0000` offset form, since the invoice list rejects a trailing `Z`.